A theater's production tool uses Claude Opus 5.6 for two jobs: one-line call reminders and untangling rehearsal conflicts across a large cast. The developer wants light reasoning for the first and deep reasoning for the second. Switching reasoning off returned a 400, and so did capping it at a number of tokens.

Both errors are expected. Claude Opus 5.6, Claude Sonnet 5.6 and Claude Opus 5.5 always think, and the Claude API rejects `{"type": "disabled"}` and a thinking budget on them. Thinking depth on these models is set with `output_config.effort`, which defaults to `medium`. In the Anthropic Python SDK, with `thinking` omitted:

```python
response = client.messages.create(
    model="claude-opus-5-6",
    max_tokens=16000,
    output_config={"effort": "high"},
    messages=[{"role": "user", "content": "Resolve these rehearsal conflicts: ..."}],
)
```

The reminder job sends the same call with `"low"` as the effort.